An on-call developer at an elevator-maintenance software company gets paged: the internal viewer for Claude sessions run on staff laptops shows every row in its list, but opening any row gives an error. She suspects her own pagination code.

The status code points elsewhere. Her viewer reads local session transcripts, which come from sessions on users' machines, through the Compliance API. Her Claude Enterprise organization uses customer-managed encryption keys (CMEK), and those transcripts are encrypted with the organization's own key. If the key can't be used, the messages endpoint returns 503 Service Unavailable instead of transcript content, while session metadata is still listed.

A full list paired with 503s on content matches that behavior, so she checks whether the key is usable. She also changes the viewer to show "transcript unavailable" rather than a blank session.